**Q: I've got a new build of a plugin that already exists in our organization. I assumed I'd have to call `client.organization.plugins.create` again in the TypeScript SDK. Is that right?**

No. An existing plugin has its own versions resource in the Anthropic TypeScript SDK, `client.organization.plugins.versions`. Calling `create` there, with the plugin's ID first, makes a new `PluginVersion` of that plugin:

```ts
const version = await client.organization.plugins.versions.create(
  pluginID,
  { ...params },
);
const versions = await client.organization.plugins.versions.list(
  pluginID,
  { ...params },
);
```

`versions.create` sends POST /v1/organizations/plugins/{plugin_id}/versions. `versions.list` sends a GET to the same path and returns a `PluginVersionsPageCursor`, which is how you see the versions that a plugin has. The method you had in mind, `client.organization.plugins.create`, posts to /v1/organizations/plugins and returns a `Plugin`.